Before approving a new tool for his team, an engineering manager wants to know exactly what comes in the package. For the VillageSQL Skills plugin on the Claude marketplace, which serves VillageSQL (MySQL with extensions), the contents are short. There is one component named Villagesql Docs, which connects to villagesql.com. There are also three skills. The first, `vsql-docs`, answers VillageSQL questions from the published documentation. The second, `vsql-extension-builder`, builds extensions in C++ or Rust, including ports from PostgreSQL. The third, `vsql-install-server`, sets up a working VillageSQL server on the machine and proves that it runs. Together they cover looking things up, building an extension and getting a server installed.